**Q: OK, I've got the tool list from my MCP server in C#. How does Claude find out those tools exist?**

Put them in a `ChatOptions` object from Microsoft.Extensions.AI, and pass that object along with each query. The C# Model Context Protocol (MCP) client tutorial does it like this:

```csharp
var tools = await mcpClient.ListToolsAsync();

var options = new ChatOptions
{
    MaxOutputTokens = 10000,
    Tools = [.. tools]
};
```

`mcpClient` is the connected `McpClient`, and `tools` holds what `ListToolsAsync()` returned. The expression `[.. tools]` places every one of those tools into the `Tools` property. The tutorial also sets `MaxOutputTokens` to 10000. The options reach Claude as the second argument of the chat client's call, `GetStreamingResponseAsync(query, options)`.